# Gateway or authorization server? A decision guide for Claude Tag federated agent access

Federated agent access lets Claude reach your systems with a short-lived identity token that names your organization and the agent making the request, which is Claude's identity in one Slack channel. Two connection types differ in who examines that token.

**Connect a gateway** when your own service will verify the identity token on every request.

**Connect an authorization server** when you already run an OAuth 2.0 server that issues tokens for your APIs. Claude presents the identity token to that server, gets one of your access tokens back, and calls the APIs with it.

Three constraints matter whichever way you lean.

*The two types draw on one limit.* An organization can have at most 5 registered gateways, and authorization server token endpoints are counted among them. Choosing an authorization server doesn't avoid the cap.

*A connected gateway's address can't be reused for a server.* If the token endpoint or the **Issuer URL** you enter is the address of a gateway connected in one of your bundles, the console answers: "That address is already connected as a gateway. Enter your authorization server's own addresses, or remove the gateway first." Either supply the addresses that belong to the server, or delete that gateway's connection from its bundle and then try again.

*Neither type serves personal sessions.* Federated connections function only in agent sessions, such as a Slack channel. A direct message with `@Claude` is a personal session, running under one person's own account, so it can't use them.

Connecting an authorization server happens on the **Federated agent access** page under **Claude Tag** in the admin settings sidebar, and it takes an organization Owner or an admin with full Claude Tag management permission.